A graduate student in genomics, Wen, keeps months of sequencing output on a lab server and wants to hand-write a rule that flags recursive deletes. She needs to know what to call the file and what goes inside it.

With the hookify plugin (anthropics/claude-plugins-official), a rule lives in `.claude/hookify.{rule-name}.local.md`. The YAML frontmatter, the block between the `---` lines, has four key fields: `name` is the rule's unique identifier, `enabled` is true or false, `event` says which kind of operation to check, and `pattern` is the regex to match. The markdown body below the frontmatter is what Claude sees when the rule triggers.

```markdown
---
name: warn-dangerous-rm
enabled: true
event: bash
pattern: rm\s+-rf
---

⚠️ **Dangerous rm command detected!**

This command could delete important files. Please verify the path.
```

Wen saves this as `.claude/hookify.warn-dangerous-rm.local.md`.